A tech lead is midway through a long Claude Code session when he has it create a `/ship` skill, a reusable command that runs his pre-commit steps. Two questions follow. Must he quit and relaunch before trying it? And must he send installation instructions to the five other developers on the project?

The first answer is no. Once Claude Code has written the skill to `.claude/skills/ship/SKILL.md`, the command is available immediately, with no restart required. He can try it in the session he already has open:

```
> /ship
```

As for the team, the skill is shared with anyone who clones the repository, because it is a file in the project's `.claude/skills/ship/` folder. A new hire who clones the project next month receives `/ship` along with the code.